**Memo scaffold markers in Claude for Law School Clinics**

The memo scaffold in Anthropic's Claude for Law School Clinics plugin uses three markers. `[RESEARCH NEEDED: ...]` stands where a rule statement is a research gap, not a conclusion; the student runs `/research-start`, the plugin's research roadmap command, and fills it in. `[STUDENT ANALYSIS: ...]` sits where the application is blank by design, to be filled by the student's reasoning. `[STUDENT CONCLUSION: ...]` does the same job for the conclusion, which is also left empty on purpose.